Prompt templates are what Claude Academy's tutorial on financial analysis workflows suggests for analyses that recur. Once a sequence of prompts to Claude has worked well, the user saves it as a template. In these workflows a sequence runs through three phases: retrieving data from integrated providers, analyzing it, and creating a deliverable such as a memo, presentation or dashboard.